A student building her first web application gets stuck on how to model her data, and she wants an answer grounded in what the database vendor itself has written. Her project uses MongoDB, and she has the MongoDB Atlas plugin for Claude. One of the plugin's key features is "Search MongoDB knowledge." The marketplace listing says that it can query official MongoDB documentation and expert guidance directly from the assistant knowledge base. She can put her modeling question to Claude in natural language and have that knowledge base queried through the plugin. This feature sits next to the plugin's data features, so the plugin that looks up documentation can also inspect the schemas and indexes of her own cluster.